**Reply got truncated in my TypeScript MCP client. How do I detect that and tell the user?**

Check the response's `stop_reason`, the Messages API field that says why Claude stopped, for the value `"max_tokens"`. The TypeScript client in the Model Context Protocol (MCP) "Build an MCP client" tutorial (TypeScript MCP SDK 2.0.0 or higher) appends a notice to its output array, `finalText`, and stops the query loop:

```typescript
if (response.stop_reason === "max_tokens") {
  finalText.push("[Reply cut off at the max_tokens limit]");
  break;
}
```

This check comes after the reply's text blocks are collected, so the partial text appears before the notice. The client sets `max_tokens` to 10000 because its model, `claude-haiku-5-5`, thinks adaptively unless told otherwise, and `max_tokens` caps thinking plus the reply.